Hannah runs a small wholesale business on the US West Coast, and her developer keeps a laptop awake with a timer that starts a reporting agent each workday at nine. When she asks when it last ran and when it runs next, nobody can say quickly.

A deployment in Claude Managed Agents (beta, Claude API) is a configured instance of an agent, and it can carry its own optional `schedule`. One form is a cron schedule, given as an expression plus a timezone. This example covers weekday mornings in Los Angeles time, shown as the API returns it:

```json
"schedule": {
  "expression": "0 9 * * 1-5",
  "timezone": "America/Los_Angeles",
  "type": "cron",
  "last_run_at": "2026-03-16T16:00:09Z",
  "upcoming_runs_at": [
    "2026-03-17T16:00:00Z",
    "2026-03-18T16:00:00Z"
  ]
}
```

The returned schedule answers both of Hannah's questions: `last_run_at` gives the latest run, and the `upcoming_runs_at` array lists timestamps for the runs ahead.